Remote Control is the Claude Code feature for running Claude Code on your own always-on machine and driving it from other devices. It is also available on Pro, Max, and Ultra plans, whereas self-hosted environments are a public beta limited to Team and Enterprise. Self-hosted environments serve a different purpose: executing cloud sessions on infrastructure that an organization operates. A team whose Claude Code use happens only on developers' own machines has nothing to configure for self-hosted environments.